Incognito chat is a type of conversation in the Claude app that does not appear in conversation history and does not save to memory, the feature with which Claude remembers projects and preferences. Anthropic introduced it on September 11, 2025, alongside memory. While memory began rolling out that day only to Team and Enterprise plan users, Incognito chat was made available to all Claude users.